# Voice Fidelity in Small Business Outreach

Anthropic's `outreach-composer` skill, one of the skills in the Small Business plugin, is built around a claim about its users: the condition owners repeat most is some version of "without sounding like a bot." An owner will not send copy that embarrasses them. The skill concludes that generated-sounding copy has no value regardless of its structure, and it treats voice fidelity, the match between a draft and the owner's own writing, as the product itself.

To make that match possible, the skill records specific traits that can be imitated. The voice profile covers how long the owner's sentences run, how they greet and sign off, their use of contractions and exclamation marks, how directly they ask, their name for their own product, their regionalisms, and what they never do. Once saved, the profile carries into every later run.

Credibility also governs the opening line. Where nothing links owner and prospect beyond category fit, Claude writes a shorter message that is plainly cold and says it is cold. A fake-warm opener is judged worse, since it reads as a mail merge.

The final safeguard before anything is shown is the slop test in `reference/slop_test.md`, which catches patterns typical of machine-written copy. Its fastest checks are four. A sentence the owner would not say out loud gets rewritten. A message that could go to any other company with two words changed is not personalized. An opening compliment about the prospect's business is deleted, because everyone uses one and everyone recognizes it. A phrase the owner has never used is cut. The skill calls this step neither optional nor a formality, as it decides whether copy is sent or rewritten by hand.